Thirty points of room to grow sounds like plenty. A car-rental help bot built on Claude scores 70 on an eval with a ceiling of 100, and its developer is eager to tune the prompt. She would ship any change worth 2 points, and the eval's measurement noise is ±4.

The `/claude-api hillclimb` workflow for iteratively improving an app against an eval lays out three numbers before starting: the noise floor, the headroom (ceiling minus baseline), and the smallest improvement the developer would act on. The noise floor is compared with both of the others. Here 4 is far below the headroom of 30 but above the threshold of 2, and exceeding either one is enough to fail. In that state the loop cannot show a real in-scope win, however good the prompt changes are. The same verdict would apply if the headroom were the number smaller than the noise.